"Tool Annotations as Risk Vocabulary" is a post on the Model Context Protocol (MCP) blog, located at https://blog.modelcontextprotocol.io/posts/2026-03-16-tool-annotations/. It frames the motivation for the work of the MCP Tool Annotations Interest Group, the community group that gathers use cases from server and client authors and evaluates existing and proposed tool annotations. The group's charter names the post as one of its resources.